For a monthly finance note, the developer of a warehouse inventory assistant needs just one number per Claude model: total tokens for March. She has started writing a loop to add up daily figures, assuming the API will return a day-by-day breakdown.

The loop isn't needed. The beta Usage and Cost Analytics API on Claude Platform (`GET /v1/organizations/analytics/usage` and `/cost`) returns rows, not time buckets. `time_bucket_width` has no default. When it is left out, each combination of `group_by[]` values comes back as one row covering the entire range. A March request with `group_by[]=model` yields one row per model. Adding `group_by[]=workspace_id` yields one row per model and workspace pair.

If finance later asks for a breakdown over time, set `time_bucket_width` to `1m`, `1h` or `1d`. Setting a bucket width makes `ending_at` required as well.